`temporal-cloud-setup` is one of the four skills in the Temporal plugin for Claude. According to its marketplace description, it sets up Temporal Cloud and then runs a sample Workflow on it for the user, "doing the work end to end." The skill is meant for situations where the user wants to set up Temporal Cloud or get started on Temporal Cloud.